**A client company rebranded. Do I have to resend their entire user profile, and can I blank out an old detail with `null` while I'm at it?**

Send only what changed. On Claude Platform, `POST /v1/user_profiles/{id}` modifies just the fields included in the request. It's the call to use when an end customer's details or account status change, as with a rebrand or an account you suspend.

A `name` or `access_type` that you send replaces the stored value, so for the rebrand, send the new `name`. Each field you include inside `external_user_details` likewise replaces its stored value.

Blanking one of those details won't work. A value in `external_user_details` can't be cleared, because the API rejects `null` with a `400`.